Claude Sonnet 4 had its deprecation announced on April 14, 2026. The model, identified in requests as `claude-sonnet-4-20250514`, was scheduled to retire from the Claude API on June 15, 2026. Anthropic recommended Claude Sonnet 4.6 as the model to migrate to. The same announcement also covered Claude Opus 4.